Before rolling out a company-research plugin to the sales floor, an IT administrator named Ravi is writing an internal guide and wants a complete inventory of its tools, including the ones that are not about searching for companies or people.

The Sumble plugin's page in the Claude marketplace lists 23 tools. Eighteen of them cover organizations, technologies, organization lists, contact lists, jobs and people. The remaining five are:

- GetAccountInformation
- GetMyCompanyProfile
- LogOut
- Query
- ListTables

These five are easy to miss when reading only Sumble's description, which focuses on researching companies, finding decision-makers and building lists. Ravi's guide would include them so that the inventory adds up to all 23 tools that the Sumble listing shows for the plugin in Claude.